**Q: I'm browsing the healthcare plugin in the anthropics/healthcare repo and found a file called LOAD-CLAIMS.md. What is it for, and when does it get used?**

A: LOAD-CLAIMS.md belongs to the fraud-detection skill of the healthcare plugin, at `plugins/healthcare/skills/fraud-detection/LOAD-CLAIMS.md`. It is the guide for mapping a payer's raw claims into the skill's canonical schema, the fixed table layout that the skill's detectors read. Claude follows it in two situations. One is when step 1 of the skill's `SKILL.md` finds that no claims database exists yet. The other is when the user points at a raw source of claims data, such as a database, a set of files or an internal system.